**Q: I'm new to this. If I add the Claude Code Security Reviewer Action and never write a filtering file, it still filters out noise by itself, doesn't it?**

It does. When no custom file is provided through the `false-positive-filtering-instructions` input, the Claude Code Security Reviewer Action (anthropics/claude-code-security-review) uses its default instructions. According to its documentation, these defaults are a comprehensive set of exclusions and criteria for filtering out false positives, which are findings that do not represent real vulnerabilities, and they are tuned to work well for most applications. A custom file is therefore optional. It exists for organizations whose security requirements, technology stack or threat model call for criteria of their own.